A developer, Xavier Park, is writing internal notes on shopping plugins and wants to know whether one of them can go beyond searching, holding items for a shopper and carrying a purchase through to the end. The Shop plugin on the Claude marketplace lists its tools, the named operations it makes available to Claude, and seven of them deal with this part of shopping.

Three work with a cart:

```
create_cart
get_cart
update_cart
```

Four work with a checkout:

```
create_checkout
get_checkout
update_checkout
complete_checkout
```

Both groups have a create, get and update tool, and only the checkout group adds a fourth, `complete_checkout`. Xavier can note that Shop's listing describes buying as an instant checkout with Shop.app once the shopper is ready.